**#wg-ig-group-creation and the Working Group template**

The #wg-ig-group-creation Discord channel is where creation of a Model Context Protocol (MCP) Working Group begins under SEP-1302, a Final proposal created on 2025-08-05 and kept as a historical record. The proposer fills out a template with four items:

- Facilitator(s), the informal role that shepherds or speaks for the group
- Maintainer(s), which is optional
- An explanation of interest or use cases, ideally from an Interest Group, though it can come from anywhere
- The first Issue, PR or SEP (MCP proposal) that the group intends to procure